**Which rate applies when Claude edits files?**

*Our app sends some editing jobs to Claude Sonnet 5.6 and others to Claude Opus 5.6. Is there one price for the text editor tool that I can plug into the cost model for both?*

No single figure covers both, because the price follows the model. The text editor tool shares the pricing structure of Claude's other tools: you pay for input and output tokens at the standard rates of whichever Claude model handles the request. A job on Claude Sonnet 5.6 is billed at that model's token prices, and a job on Claude Opus 5.6 at its own.

Include the tool's additional input tokens in the count. With `text_editor_20250728`, that is 974 tokens on Claude 4.7 and later models, a group that includes both of yours.